An introductory line is a small addition that Claude Opus 5.6 migrations call for in one situation. When your Messages API code sends a system message after tool results, and that message holds a decision or a handoff note, add an introductory line. This step is the same for every starting model, whether that is Claude Opus 5.5, an earlier Opus model, or Claude Sonnet 5 or later.